The report-pack skill in Anthropic's Small Business plugin describes the connectors it names as "the tested paths, not a wall." A connector is a link between the plugin and one of the owner's tools. If the owner wants the report-pack flow to use a tool that isn't connected or listed, the skill tells Claude to offer the `build-connector` skill.